Halfway through a long refactor, Priyanka's provider refused the model that her Claude Code session was using, and Claude Code carried on with a model of its own choosing. She is comparing results across branches and doesn't want Claude Code to pick a substitute for her.

Setting the environment variable `CLAUDE_CODE_DISABLE_MODEL_ACCESS_FALLBACK` to `1` stops Claude Code from switching to a model that it picks when the provider refuses the session's model. Priyanka needs Claude Code v2.1.285 or later, and she adds it under the `env` key of `~/.claude/settings.json` so that it applies every time `claude` runs:

```json
{
  "env": {
    "CLAUDE_CODE_DISABLE_MODEL_ACCESS_FALLBACK": "1"
  }
}
```

One fallback remains. On Amazon Bedrock and Google Cloud's Agent Platform, Claude Code still falls back during its startup model checks.